**The "Engineering" group in the List RBAC Groups example**

"Engineering" is the name of the sample group in the example response of List RBAC Groups (`GET /v1/organizations/rbac_groups`), a Claude API endpoint available to Claude Enterprise organizations only. Its `type` is `"rbac_group"` and its `source_type` is `"direct"`. The `id` starts with `rbac_group_`, while the `role_ids` array holds one ID that starts with `rbac_role_`.

```json
"id": "rbac_group_012rppKaSVsmTo6NqRDXQXNF",
"name": "Engineering",
"role_ids": ["rbac_role_016J8xVtKpDq3Wy9ZmN2hR4s"],
"source_type": "direct",
"type": "rbac_group"
```